**`client.organization` versus `client.beta.organization` in EFS setup**

These two Python SDK paths split the storage work for Enterprise Frontier Safeguards (EFS, beta) on Google Cloud. `client.organization.external_keys.create` registers a platform's Cloud KMS key and returns an ID that starts with `ekey_`. Under the beta path, `providers.google.projects.data_controls.update` saves the storage settings and `.retrieve` reads them back. The key ID links the two, passed per region in `cmek`:

```python
data_controls = client.beta.organization.providers.google.projects.data_controls

data_controls.update(
    project_number,
    cmek={
        "type": "enabled",
        "external_key_ids": {"us": "ekey_011CZkZFr7KpXc4nMgSvQh3w"},
    },
    storage={
        "type": "enabled",
        "buckets": {
            "us": {"project_number": "BUCKET_PROJECT_NUMBER", "bucket_name": "YOUR_BUCKET_US"},
        },
    },
)
print(data_controls.retrieve(project_number))
```